`aws-external-anthropic:CreateFile` authorizes file uploads through `POST /v1/files` on Claude Platform on AWS. Two neighboring IAM actions handle other file tasks: `ListFiles` authorizes `GET /v1/files`, and `DeleteFile` authorizes `DELETE /v1/files/{id}`. File actions do not open the model routes. An application that also looks up models needs `ListModels` for `GET /v1/models` or `GetModel` for `GET /v1/models/{id}`, depending on which request it sends.